The MCP Agents Interest Group has an in-scope item called Agents Extension Evaluation. Under it, the group examines agent-backed use cases of the Model Context Protocol (MCP), including the agent-as-tool, remote-agent, and supervisor/sub-agent patterns. The aim is to determine whether MCP needs an Agents Extension to complement Tasks, a part of MCP that the Tasks and Events WG (Working Group) owns.